**Posting ultrareview results without an interactive session**

Suppose you want Claude Code (v2.1.227 or later) to review a `github.com` pull request in the cloud and leave the findings on it with no dialog to answer. A `claude -p '/code-review ultra'` run can't do this: the process ends before the findings come back, so the PR gets no comment. The route that works for ultrareview, which is in research preview, is the `claude ultrareview` subcommand plus the `--post` flag. Supplying the flag there is how you consent, so no confirmation comes before the post.